**What `max_tokens` covers when Claude thinks**

`max_tokens` in the Claude API is one limit shared by thinking and text, and Claude doesn't write past it. In a tool loop, where an application sends a series of requests, every request carries a limit of its own. Server tools add one wrinkle: a single request that uses them can call the model more than once. As a result, the `usage.output_tokens` reported for such a request can be higher than the `max_tokens` value it set.